# One Scope, Several Endpoints: A Zoom Phone Comparison

In the granular scopes reference of the Zoom plugin for Claude (`partner-built/zoom-plugin/skills/oauth/references/granular-scopes.md` in anthropics/knowledge-work-plugins), a granular scope is the OAuth permission string assigned to a Zoom API endpoint. Several Zoom Phone endpoints do not have a scope to themselves. The table compares five shared scopes from the Provider Exchange, Recordings and SMS groups.

| Shared scope | Endpoints mapped to it | Forms listed |
|---|---|---|
| `phone:read:list_peering_numbers` | "List carrier peering phone numbers", "List peering phone numbers" | `:admin`, `:master` |
| `phone:read:call_recording` | "Get recording by call ID", "Download a phone recording" | unsuffixed, `:admin`, `:master` |
| `phone:update:call_recording` | "Update Auto Delete Field", "Update Recording Status" | unsuffixed, `:admin`, `:master` |
| `phone:read:sms_session` | "List user's SMS sessions in descending order", "Sync SMS by session ID", "Get SMS session details" | unsuffixed, `:admin`, `:master` |
| `phone:read:list_sms_sessions` | "Get user's SMS sessions", "Get account's SMS sessions" | unsuffixed, `:admin`, `:master` |

The Provider Exchange row stands apart from the rest. Its two peering lists can be matched only by `phone:read:list_peering_numbers:admin` or `phone:read:list_peering_numbers:master`, whereas the four recording and SMS scopes also come without a suffix.

Of the five, `phone:read:sms_session` has the most endpoints, with three. The user-level and account-level SMS session lookups are not given separate resource names, since both sit under `phone:read:list_sms_sessions`.

Removal of a recording is not folded into the update scope. "Delete a call recording" has `phone:delete:call_recording`, which is likewise listed bare, as `:admin` and as `:master`.